**`'singleDouble'` and `'doubleSingle'` borders**

`'singleDouble'` and `'doubleSingle'` are two `borderStyle` values for a `Box`, an element that a Claude Code mod (a plugin with a hooks module) returns from a `ui.render` hook. In the terminal, `'singleDouble'` draws thin lines on the top and bottom and double lines on the sides, giving the top edge `╓──╖`. `'doubleSingle'` reverses that: double lines on the top and bottom, thin lines on the sides, and the top edge `╒══╕`.

```js
borderStyle: 'singleDouble'
```